Given a bundle ID, reading a ClaudeTag bundle and editing it use one URL, /v1/organizations/claude_tag/bundles/{bundle_id}. The read goes out as GET and the edit goes out as POST, and Go code receives a `*anthropic.BetaClaudeTagBundle` from either one. In the Anthropic Go SDK, these requests belong to the beta methods `Get` and `Update` of `client.Beta.Organization.ClaudeTag.Bundles`.

```go
// query: anthropic.BetaOrganizationClaudeTagBundleGetParams
bundle, err := client.Beta.Organization.ClaudeTag.Bundles.Get(ctx, bundleID, query)

// params: anthropic.BetaOrganizationClaudeTagBundleUpdateParams
updated, err := client.Beta.Organization.ClaudeTag.Bundles.Update(ctx, bundleID, params)
```